An astronomy group's observation-log assistant alternates between Mythos versions and trims nightly sessions by summarizing early messages while preserving the last few verbatim. The developer needs to know which versions survive a change of cloud. The technique is keep-tail compaction, in beta on the Messages API with `compact-2026-09-04`, and its Mythos listings are:

| Platform | Claude Mythos models |
| --- | --- |
| Claude API | 5.2, 5.1, 5, Mythos Preview |
| Claude Models on Google Cloud (Google managed) | 5.2, 5.1, 5 |
| Microsoft Foundry (hosted on Anthropic) | 5.2, 5.1, 5 |
| Amazon Bedrock | 5.1, 5 |
| Amazon Bedrock (bedrock-runtime) | 5.2, 5.1 |

Claude Mythos 5.1 is the version common to all five rows. Claude Mythos Preview appears on the Claude API alone. Claude Platform on AWS and Microsoft Foundry (hosted on Azure) list no Mythos model for the feature.